The platform lead at a freight-tracking company is writing Terraform that sets up workspaces for each team, using an Admin API key. She copies a provider block from an application repository, including its workspace line, and asks whether the line can stay.

It has to go. The Anthropic Terraform provider classes two kinds of credential as organization-level: Admin API keys, and federation or login tokens whose only OAuth scope is `org:admin`. The provider lists no acting workspace for them, and a block that uses one can't set `workspace_id`.

On the Claude API, her block still needs the organization pin:

```hcl
provider "anthropic" {
  organization_id = "00000000-0000-0000-0000-000000000000"
}
```

The same block shape applies if she later replaces the Admin API key with a login or federation token limited to `org:admin`.